Giving a service account a chosen role in the default workspace, such as `workspace_developer`, takes an explicit add even though the account is already a member there. All service accounts on Claude Platform belong to the default workspace implicitly as `workspace_user`. The Claude API call that makes the membership explicit and sets the role is Create Service Account Workspace Member, `POST /v1/organizations/workspaces/{workspace_id}/service_accounts`.